**spiffe-helper outside a container sidecar**

spiffe-helper is not limited to Kubernetes sidecars. On virtual machines and bare-metal hosts it is run as a system service alongside the workload that calls the Claude API. Its task is unchanged: it gets a JWT-SVID (signed workload identity token) from the SPIRE Agent socket, writes it to a file, and refetches it before expiry. The helper and the workload are both pointed at a shared directory, which is where the token file is handed over.